# How Claude Tag behaves around channels shared across an Enterprise Grid

Claude Tag is Claude working inside Slack, where people mention `@Claude` in channels and threads. A Slack Enterprise Grid can contain several workspaces, each of which can be paired to a Claude organization, and one channel can be shared across more than one of those workspaces. Sharing changes Claude's behavior in several ways.

**Requests made from elsewhere.** Claude can't write to a Grid-shared channel from a conversation outside it. The limit holds even when every workspace in the channel belongs to a single Claude organization and Claude answers direct mentions inside that channel. When a request needs Claude to act in such a channel, the refusal appears in whichever conversation the request was made. Claude phrases it in its own words, so the wording varies, but the reason it gives can be "Claude isn't available in channels shared across your Enterprise Grid". Pointing the request at a single-workspace channel, or moving the conversation to one, resolves it.

**Threads that predate the sharing.** A thread's session that started before the channel became shared stays bound to one workspace's configuration, so it can't continue in front of every workspace that now sees the channel. Claude posts: "This channel is now shared across multiple workspaces, so this thread's earlier session can't continue here. Please @-mention me in a new thread." A new thread works because it starts under the channel's current sharing.

**Who is asking.** Before acting on a request in a Grid-shared channel, Claude checks which workspaces the sender belongs to. If it can't confirm that the sender's workspace belongs to the Claude organization the conversation uses, the sender receives a notice that begins "Claude can't work with you in this conversation". Nobody else in the channel sees that notice.